**Q: We're moving our API calls to Claude Platform on AWS. Will the egress rules for Anthropic's IP ranges still let them through?**

Those rules won't apply to the new traffic. On Claude Platform on AWS, API requests go to this endpoint:

```text
aws-external-anthropic.{region}.api.aws
```

Substitute your workspace's AWS region for `{region}`. The hostname resolves to AWS IP address ranges, which AWS publishes in its VPC documentation. It doesn't resolve to Anthropic's inbound IP addresses (`160.79.104.0/23`, `153.61.224.0/22`, and `2607:6bc0::/48`), so base the egress rules for these API requests on the AWS destination.